**Annotated template: asking Anthropic to approve an EFS platform on Google Cloud**

Approval from the Anthropic account team is required before a company can offer Enterprise Frontier Safeguards (EFS, in beta) to its end customers on Claude models on Google Cloud (Google managed). Projects are linked first and the request follows.

**Before writing.** In the Verification Portal (portal.anthropic.com), open **Linked accounts** and click **Link account**. Choose **Google Cloud**, type the project ID, run the gcloud commands that appear, and click **I've granted access**. Finish by selecting **Customer use** and clicking **Verify**. Check the signed-in Anthropic organization beforehand, since you have no way to unlink a project yourself.

**The message.**

> Please approve our organization as an EFS platform.
> Organization name: [name]
> Own encryption key: [yes or no]
> Projects that will call Claude with EFS: [project numbers]

Those three items are what the account team needs. The last one asks for project numbers rather than project IDs. Look up each number this way:

```bash
gcloud projects describe PROJECT_ID --format='value(projectNumber)'
```

**A question worth adding.** EFS storage is organized by region, meaning a group of endpoints: `us` covers US multi-region, `eu` covers EU multi-region, and `global` covers Global. A regional endpoint needs a conversation with the account team first, so raise it if you plan to use one. Batch prediction is outside EFS coverage.

**What comes back.** At some point the account team asks you to accept the EFS terms for customer use. After approval, they send the Terraform module that creates your buckets. Extract it into a folder named `module`:

```bash
mkdir module && tar -xf download.tar -C module
```

Then follow `module/cms-setup/README.md` to check the files.